`stop_reason: "refusal"` is the value a Messages API response carries when Claude Opus 5.6's safety classifiers decline a request. The same response names the refusal category in `stop_details.category`, which is spelled `stopDetails.category` in Java and PHP and `StopDetails.Category` in C# and Go. With the Python SDK, the check goes right after the call:

```python
response = client.messages.create(...)

if response.stop_reason == "refusal":
    # Handle refusal appropriately
    pass
```